# How to size a large PDF-to-dataset job on the Message Batches API

Suppose a team must convert a 500-page parts catalog PDF into one long structured output using Claude Opus 4.6. Three limits matter, and each was affected by a March 2026 release.

**Step 1: ask the Models API what the model supports.** Capability fields arrived on March 18, 2026. Request a single model or list them all:

```
GET /v1/models/{model_id}
GET /v1/models
```

Both responses gained `max_input_tokens`, `max_tokens` and an object named `capabilities`. Reading them in code replaces hard-coded guesses about a model.

**Step 2: check the page count against the media limit.** The media limit counts images or PDF pages per request. On March 13, 2026, it went from 100 to 600 for requests using the 1M token context window. A 500-page catalog falls under the raised figure and over the old one.

**Step 3: plan throughput against standard limits.** The same March 13 release removed the dedicated 1M rate limits for all supported models. Standard account limits applied across every context length from then on, so the plan needs no separate long-context allowance.

**Step 4: make room for the output.** The `max_tokens` parameter caps what the model generates. On March 30, 2026, that cap was raised to 300k under three conditions:

- The request went through the Message Batches API.
- The model was Claude Opus 4.6 or Claude Sonnet 4.6.
- The request included the `output-300k-2026-03-24` beta header.

The raise targeted longer single-turn outputs, and structured data was one of its named uses, next to long-form content and large code generation tasks.